**I dropped everything before a later `compaction` block, and a tool I'd added mid-conversation disappeared. Bug?**

That's expected. Dropping those messages undoes any `tool_addition` or `tool_removal` block among them.

The drop itself has two conditions under threshold compaction (`compact_20260112`) with async tools on the Claude Messages API. The block must have a summary, and no async call can be running at it, meaning that no call's latest earlier result has `status: "running"`. A block whose `content` is `null` has no summary: the API ignores it and nothing is compacted, so the original messages stay. Messages that you kept for a running call can go at a later block that meets both conditions. Before you cut, check them for tool changes that you still need.